Describing a reconciliation gap in TRES Finance takes several fields per row. The owner comes from `belongsTo` (`id`, `name`, `identifier`) and the token from `asset` (`key`, `identifier`, `symbol`, `platform`). The row also carries `id`, `amount`, `calculatedBalance`, `state`, `status` and `gap`, while `pendingTransactionsCount` and `pendingTransactionsTotalAmount` cover pending transactions. A top-level `totalCount` sits beside the results. All of these are selected from the GraphQL `reconciliation` query by `tres-recon-gaps`, a skill in the TRES Finance plugin for Claude Code.